For three evenings, Tom, an instructional coach, has been stitching together slides from different places for an AI session with teachers. He still has no speaking notes, and his activities suit middle school teachers but leave the kindergarten team with nothing relevant to do.

He can stop building from scratch. The Claude Academy course AI Fluency for pK-12 Train the Trainer provides educators with a ready-to-run workshop kit. The kit includes a slide deck along with its facilitator guide, which addresses his missing notes, and a learner workbook with grade-band exercises, meaning activities organized by ranges of grades. Tom takes the course, learns how to use the kit, presents from the deck with the guide beside him, and gives participants the workbook for their exercises.